**Payload of `user_profile.program_status_updated`**

`user_profile.program_status_updated`, the Claude Platform webhook event for possible Enterprise Frontier Safeguards (EFS) status changes, carries no status. Its top level has `type`, `id` and `created_at`, and its `data` holds `type`, `user_profile_id`, `id` and `organization_id`. The `data.user_profile_id` value names the customer's user profile, whose current status is read from `programs.efs` with `GET /v1/user_profiles/{id}`.

```json
{
  "type": "event",
  "id": "whe_8c1d3e7a2f9b4d6e0a5c7f1b3d9e2a4c",
  "created_at": "2026-11-20T17:02:41Z",
  "data": {
    "type": "user_profile.program_status_updated",
    "user_profile_id": "uprof_011CZkZCu8hGbp5mYRQgUmz9",
    "id": "uprof_011CZkZCu8hGbp5mYRQgUmz9",
    "organization_id": "org_011CZkZBj9RsYd3wNcHvKq6t"
  }
}
```